**`version: "latest"` for an Agent Skill**

`version: "latest"` is a setting in a `container.skills` entry, the object that names an Agent Skill in a Claude Messages API request. It makes the request use the most recently published version of that Skill. The field concerns the Skill only: the code execution tool, which Skills require, has its own version, given by its `type` in `tools`. A Python SDK argument for the Excel Skill looks like this:

```python
container={
    "skills": [{"type": "anthropic", "skill_id": "xlsx", "version": "latest"}]
}
```